**Q: I'm writing HTML for a Claude for Manufacturing skill. What markup does the house style use for a correction that's waiting on approval?**

It uses the proposal block, a `<div class="panel proposal">` holding three parts: a `status status--warn` pill reading "Awaiting approval", an `<h3>` naming the fix, and a paragraph explaining it. The illustrative example in the plugin's `shared/artifact-style.md` proposes stripping a revision suffix from part numbers while preserving the revision data in a separate column:

```html
<div class="panel proposal">
  <span class="status status--warn">Awaiting approval</span>
  <h3>Strip revision suffix</h3>
  <p>37 records match if the <code>Rev 2</code> suffix is stripped from the
     quality export's part numbers. Revision data exists on that side only and
     would be preserved in a separate column.</p>
</div>
```

The heading and paragraph change with each proposed fix.